**Credential lifetime versus sign-in frequency**

How often users of Claude Desktop on 3P sign in for Amazon Bedrock depends on the access portal session duration in IAM Identity Center. A separate value governs the lifetime of the temporary AWS credentials, after which the app asks IAM Identity Center for fresh ones. An administrator sets that second value to somewhere from 8 to 12 hours. It is the permission set's **Session duration**, and changing it leaves sign-in frequency alone.